**Could the Anthropic Terraform provider ever send my admin token somewhere other than Anthropic?**

It can if the `ANTHROPIC_BASE_URL` environment variable names a proxy or gateway. When you manage organization resources on the Claude API with an organization-level credential, such as an `org:admin` login, the beta provider can send that admin token to the address in the variable. Remove the variable for every Terraform command you run in that setup:

```bash
env -u ANTHROPIC_BASE_URL terraform plan
env -u ANTHROPIC_BASE_URL terraform apply
```

The prefix belongs on each command, destroy included, for as long as the variable points at a proxy or gateway.